Before revealing a suggested move, a chess-coaching app fills a side panel with a digest of the model's thinking. After the upgrade from Claude Sonnet 5.5 to Claude Sonnet 5.6, the panel stays blank for a while and then fills all at once. On hard positions the mobile client gives up first. The logs show no API error.

This is a timing change in thinking summaries, which the app requests with `display: "summarized"`. Claude Sonnet 5.5 streams each summary while the reasoning is under way. Claude Sonnet 5.6 returns each summary only after the reasoning ends. The rest of the response, including the move explanation, still streams.

Since nothing fails on the API side, the fix belongs in the streaming client: update it to show progress during the wait and to avoid timing out before the summary arrives.